**I'm writing a parser for the Claude API call that lists a workspace's service account members. Is the response a bare array?**

It is an object with two fields. The beta List Service Account Workspace Members endpoint, `GET /v1/organizations/workspaces/{workspace_id}/service_accounts`, returns `data`, an array of `BetaServiceAccountWorkspaceMember` objects, and `next_page`, which is a string or null.

Your parser should iterate over `data` for the memberships and treat `next_page` as nullable. A string value is an opaque cursor to send as the `page` query parameter for the next page, and null means no more results remain. To fetch real responses for testing, use an OAuth access token with the `org:admin` scope, since Admin API keys are not accepted.